Cowork in Claude Desktop is eligible under Anthropic's Business Associate Agreement (BAA) only when the HIPAA configuration is applied. The Primary Owner of a Claude Enterprise organization applies that configuration to Claude Code (local mode) and Cowork (local mode), separately from enabling HIPAA. Cowork in the cloud is not covered under the BAA.